# Usage and Cost Reports in the Claude API's Organization Endpoints

The beta Organization endpoints of the Claude API give an organization several ways to see how much it has used and what it has spent. All of them are read with `GET`, and they differ in what they measure and how they group the results.

Two reports sit under the `usage_report` path. Get Messages Usage Report, at `GET /v1/organizations/usage_report/messages`, covers the organization's Messages API usage and aggregates it into time buckets. Anthropic's API reference labels it Legacy. Get Claude Code Usage Report, at `GET /v1/organizations/usage_report/claude_code`, concerns Claude Code users and retrieves their usage metrics aggregated by day. Its stated purpose is to let organizations analyze developer productivity and build custom dashboards, and it carries no Legacy label.

Money is the subject of Get Cost Report, at `GET /v1/organizations/cost_report`. It reports the organization's Claude API costs in USD, and its buckets are daily. Like the Messages report, it is labeled Legacy.

A second approach lives under the `analytics` path, where results cover a date range and are broken out by dimension. Get Token Usage By Dimension (`GET /v1/organizations/analytics/usage`) does this for token usage, and Get Cost By Dimension (`GET /v1/organizations/analytics/cost`) does it for cost in USD. Neither of the two is labeled Legacy.

```
GET /v1/organizations/usage_report/messages
GET /v1/organizations/usage_report/claude_code
GET /v1/organizations/cost_report
GET /v1/organizations/analytics/usage
GET /v1/organizations/analytics/cost
```

Of these five paths, the first and third are the Legacy ones.